If Claude Desktop devices update less often than expected after an administrator chose the stable channel, capitalization is one thing to check. Writing `Stable` with a capital letter gives the app an unreadable value, and any unreadable channel value is read as `staggered`, the slower channel. Leaving the setting unset, by contrast, gives `stable`. The fix is to write the value of the `releaseChannel` managed-configuration key entirely in lowercase, as `stable`.